A `ResultMessage` in the Python Agent SDK with `subtype="success"`, `is_error=True` and a `stop_reason` other than `"refusal"` or `"tool_deferred_unavailable"` describes a turn that ended on an error, such as an API error, which Claude Code reported in place of a model response. Three fields explain it: `terminal_reason` gives the cause, `result` gives the message, and `api_error_status` gives the HTTP status when the API returned one. Because `result` can be empty here, also check the status and the content of the preceding `AssistantMessage`.